**Examples, strict mode, or code execution callers for browsing?**

A developer who wants to attach `input_examples` to the browser tool, set `strict: true`, or list a code execution caller in `allowed_callers` will get an `invalid_request_error` from the Claude API. So will one who gives the entry a `name`, puts `defer_loading` at the entry level, or sends the `fine-grained-tool-streaming-2025-05-14` beta header. The reason is shared: `browser_toolset_20260801`, the browser use tool, is a client toolset (Anthropic defines it and your application executes its calls), and client toolsets support none of those.